A skill, in Claude Code, is a folder of markdown that the agent reads on demand. Anthropic's data team, in its June 3, 2026 article on self-service analytics with Claude, describes a skill as an analytics agent's procedural knowledge: which sources to consult in what order, how to navigate ambiguous data, and what a finished analysis looks like. The team contrasts this with sources of truth, the reference surfaces for navigating the warehouse, which supply declarative knowledge such as what a metric means.